The `/close-month` workflow in Claude for Small Business, which reconciles accounts and prepares a close packet for the accountant, works with 14 connectors. These links to existing tools cover Expensify, Google Drive, Gusto, MYOB, NetSuite, PayPal, Intuit QuickBooks, Ramp, Shopify, Square, Stripe, Xero, Zapier, and Zoho Books. An owner can also upload bank and processor statements, and Claude closes the month from those files.